# Streaming responses in the Anthropic Java SDK

A non-streaming call to the Claude API hands back one finished `Message`. A streaming call delivers the response in pieces called chunks, and a program can act on each chunk the moment it arrives instead of waiting for the whole response. In the Anthropic Java SDK, the streaming method for messages is `createStreaming(params)`, and every chunk it produces is a `RawMessageStreamEvent`.

The return type of `createStreaming` depends on the kind of client. In the examples below, `client` is a synchronous `AnthropicClient` and `params` is a built `MessageCreateParams`. The code uses JDK 25's `IO.println()`; on earlier JDKs, back to Java 8, substitute `System.out.println()`.

## Synchronous clients

A synchronous client returns `com.anthropic.core.http.StreamResponse`. Open it in a try-with-resources statement and read the chunks through `stream()`:

```java
try (StreamResponse<RawMessageStreamEvent> streamResponse = client.messages().createStreaming(params)) {
    streamResponse.stream().forEach(chunk -> IO.println(chunk));
    IO.println("No more chunks!");
}
```

The line after `forEach` runs once the chunks are exhausted.

## Asynchronous clients

An asynchronous client returns `com.anthropic.core.http.AsyncStreamResponse`. Here the program registers a handler with `subscribe()`, and the handler receives each chunk:

```java
client.async().messages().createStreaming(params).subscribe(chunk -> IO.println(chunk));
```

This form does not block the current thread. Unless configured otherwise, async streaming runs on a cached thread pool `Executor` that is dedicated to the client, so each client has its own.

## The two forms side by side

| Client | Return type | How chunks are consumed |
| --- | --- | --- |
| Synchronous | `StreamResponse` | `stream()` inside try-with-resources |
| Asynchronous | `AsyncStreamResponse` | `subscribe()` with a handler |